**Q: Minimal join config for Zoom Video SDK in Flutter: which fields?**

Five, going by the minimal shape in the "Session Join Pattern" example from the Zoom plugin for Claude (`partner-built/zoom-plugin` in anthropics/knowledge-work-plugins). Its `JoinSessionConfig`, the object handed to `joinSession`, sets `sessionName`, `token`, `userName`, `audioOptions` and `videoOptions`. The `token` field carries the Video SDK JWT that the backend signs.

```dart
final joinConfig = JoinSessionConfig(
  sessionName: 'my-session',
  token: '<VIDEO_SDK_JWT>',
  userName: 'Mobile User',
  audioOptions: {'connect': true, 'mute': true},
  videoOptions: {'localVideoOn': true},
);
```

The first three fields take strings in this example, while the two options fields take maps.